**If I move my personal Claude account into our Team workspace and don't like it, can I undo it? Also, can I choose only my work chats?**

Neither is possible. A move from a personal Claude account into a Team or Enterprise organization can't be reversed, and there's no way to select which chats go. You do get to look before committing: the last screen lists what will and won't move from your account, and nothing changes until you click "Move now." The content that moves is the same on both paths, so it makes no difference whether you start the migration yourself or, on Enterprise, your admin claims your account.